**Q: I assumed the `output-300k-2026-03-24` header would work on a normal synchronous Messages call to Claude. Doesn't it?**

It does not. That header turns on extended output, a beta feature that lifts the `max_tokens` cap from 128,000 to 300,000, and the feature works only on the Message Batches API. To use it, submit your request inside a batch and collect the result asynchronously.

Model choice is the second condition. The model must have a batches ceiling listed in the output limits table of the Claude Platform docs. Claude Opus 5.5 (`claude-opus-5-5`) is one that qualifies. Being available for ordinary batch processing is not enough: Claude Opus 5.6 and Claude Sonnet 5.6 run in batches but reject requests above 128,000 output tokens.